# How Claude Code reads, searches and changes code

Claude Code ships with built-in tools that help Claude understand and modify a codebase. Each tool has a fixed name, and that name is the exact string you write in permission rules, subagent tool lists and hook matchers. These three places also decide which tools Claude can use and when it asks first: permission rules in your settings, hooks, or the tool list of a subagent.

**Reading.** `Read` returns the contents of files. When Claude Code is in Manual mode, `Read` asks before it opens most files outside your working directories.

**Searching.** `Glob` finds files through pattern matching, while `Grep` looks for patterns inside file contents. On macOS, Linux and WSL, both tools are absent by default, so you shouldn't assume that they exist in a session on those systems.

**Understanding code.** `LSP` supplies code intelligence through language servers. With it, Claude can jump to a definition, find references, and report type errors and warnings.

**Changing files.** `Edit` makes targeted edits to specific files. Jupyter notebooks have a tool of their own, `NotebookEdit`, which modifies notebook cells.

**Running commands.** `Bash` executes shell commands in your environment. `PowerShell` executes PowerShell commands natively, where that tool is available.

A rename shows how the tools fit together. Claude can find the references to a function with `LSP`, view the files with `Read`, change them with `Edit`, and run the tests with `Bash`. A permission rule that governs the test run refers to the tool as `Bash`, spelled exactly that way.